**I assumed the CoinGecko connector for Claude only covers a few hundred of the biggest coins. Is that right?**

No, the coverage is much wider than that. According to its listing in the Claude marketplace, the CoinGecko connector supplies data for 20,000+ coins. The listing names four kinds of data for those coins: real-time prices, market cap (market capitalization), trading volume and rank. So a question to Claude about a coin's current price, its market cap, how much of it is trading or where it ranks falls within what the connector is described as providing. The 20,000+ figure is the listing's own claim.